Setting `"version": "latest"` on an Agent Skill in the Claude Messages API `container` parameter makes each request pick up the Skill's newest version automatically. This is the recommended choice for development, when you are iterating on the Skill's files. Production is different: there the recommendation is to pin a specific version. A development `container` in Python looks like this:

```python
container = {
    "skills": [
        {
            "type": "custom",
            "skill_id": "skill_01AbCdEfGhIjKlMnOpQrStUv",
            "version": "latest",
        }
    ]
}
```